`Get`, `Archive` and `Delete` on `client.Beta.Environments` share one argument pattern in the Anthropic Go SDK: a context, the ID of a Claude Managed Agents (beta) environment (`env_...`), and a params struct named after the method, which can be empty. `List` differs, because it takes no ID. Archiving makes the environment read-only while existing sessions continue, and deleting works only if no sessions reference it.

```go
environments, err := client.Beta.Environments.List(ctx, anthropic.BetaEnvironmentListParams{})
env, err := client.Beta.Environments.Get(ctx, environment.ID, anthropic.BetaEnvironmentGetParams{})
_, err = client.Beta.Environments.Archive(ctx, environment.ID, anthropic.BetaEnvironmentArchiveParams{})
_, err = client.Beta.Environments.Delete(ctx, environment.ID, anthropic.BetaEnvironmentDeleteParams{})
```

Check `err` after each call in real code.